SEP-986 (created 2025-07-16) introduces a Model Context Protocol (MCP) tool name format that is not backwards compatible for some existing tools: those whose names use disallowed characters or exceed the 64-character length limit. To minimize disruption, the proposal says existing non-conforming names SHOULD be supported as aliases for at least one major version, together with a deprecation warning. SEP-986 is a Final historical record, and authoritative requirements live in the current MCP specification.